Who needs verification before calling a 5.2 model on the Claude API? An organization needs it for Claude Mythos 5.2 (`claude-mythos-5-2`), which Anthropic limits to those verified through its verification programs, for example the Cyber Verification Program. There are two routes to request access: contact your account team, or apply to whichever program covers your use case. The model that any Claude API customer can call is Claude Fable 5.2, as `claude-fable-5-2`.